An IT director at a logistics company watches her small team spend most of each week on routine employee requests. She wants software that answers many of them automatically, and she would prefer something built for service teams.

Serval is one product that fits this description. It is listed on Claude Marketplace under the heading "AI-Native Service Management" and is marked as powered by Claude. The listing describes Serval as an AI-native service management platform that resolves employee requests automatically, using AI agents built for IT and enterprise service teams. Admins describe what they need in plain language, Serval's Claude-powered agent Catalyst builds the workflow, and a help desk agent then resolves requests in Slack or Microsoft Teams. These descriptions are the provider's own, since providers are responsible for their product content on Claude Marketplace.